**How recent were the Zoom Virtual Agent samples at validation?**

2024-10-16 is the date on the newest commit seen in each of Zoom's two Virtual Agent sample repositories at the time they were validated. On the iOS side, that commit's message refers to an update of the URL opening method, and its hash is `dd31e95`. On the Android side, the message refers to the deprecation of `OpenUrl`, and the hash is `faab2b6`. These observations are recorded in Samples Validation, a reference in the virtual-agent skill of the partner-built Zoom plugin for Claude.